**"None of the Slack workspaces this channel is shared with is set up for Claude Tag yet"**

The reply "None of the Slack workspaces this channel is shared with is set up for Claude Tag yet. A workspace admin can set one up here." is the shared-channel form of Claude Tag's not-set-up message. It appears in a channel shared across workspaces in a Slack Enterprise Grid. It means that none of the workspaces sharing the channel has been paired with a Claude organization on a Team or Enterprise plan, and running the pairing flow is the fix.